After a long chat with Claude, the owner of a tea shop finally has cards and a poster he likes. Many decisions were made along the way, and he has started copying them into a notes app so he won't lose them.

Claude can do that work. At the end of the design collaboration, he asks it to write a brand guidelines document from the insights shared in the chat:

```
Based on our conversation and the materials you just created, write a comprehensive brand guidelines document that captures: color palette with exact hex codes and usage rules, typography specifications (fonts, sizes, weights, spacing)
```

He extends the list with his aesthetic principles. The document turns the conversation into reusable knowledge, which he provides as reference the next time he works with Claude.